Two readings on the Inference hooks settings page can mislead a Claude Enterprise administrator watching an AI security server. A high failure rate beside an empty **Circuit breaker tripped** field is consistent, because DNS and network errors add to **Failures per minute** without ever tripping the breaker. Zero failures and an empty error list may mean only that Anthropic couldn't read the counters, not that the server is working. Both readings come from the endpoint health panel, which works on a best-effort basis.